A developer listing chats through the Claude Platform Compliance API should not assemble a cursor from a chat's or a message's ID. Pagination cursors are opaque, and the correct source for them is the previous page's `first_id` or `last_id`. On the chat and chat message endpoints, an `after_id` or `before_id` value that cannot be decoded fails with status 400 and type `invalid_request_error`. The message identifies the parameter at fault, for example `Invalid pagination cursor for 'after_id'`.